Once a summary block has come back, an application might be inclined to run a few more turns on the full history before using it. The Claude API procedure says otherwise: the next request after the block's arrival should already carry the block in place of the summarized messages. Doing so keeps valid the thinking that was produced while the summary was in progress. This prompt handover is the fourth and last step of background compaction, the beta feature also called async compaction.